**Would upgrading my personal plan to Claude Ultra get me Access Transparency? If not, what about a business plan?**

The upgrade won't help. None of the consumer plans (Claude Free, Pro, Max, and Ultra) is eligible for Access Transparency, the record of human access to customer content by Anthropic personnel. Moving chat use to a business product doesn't bring coverage either: Claude for Work and Claude for Enterprise claude.ai seats are not covered, so human access to content from them generates no `anthropic_access` events. The Playground in the Claude Console is also uncovered. For eligible customers, coverage applies to the Claude API, Claude Code with an API key, Claude Platform on AWS, and Claude Models on Google Cloud (Anthropic managed).